**Telling whether a user event is still queued in an Amazon Bedrock session**

A message, interrupt, tool confirmation or custom tool result may wait in a queue before a Managed Agents session on Amazon Bedrock (beta) processes it. During that wait, the listed event has no processing timestamp. The missing field is `processed_at`. This applies to events of type `user.custom_tool_result`, `user.tool_confirmation`, `user.interrupt` and `user.message`; on `user.message`, the timestamp marks when the agent finished processing the message.